**Am I right that after updating to Claude Code 2.1.259, our `allowedMcpServers` list stops filtering servers from `managed-mcp.json`? One we had excluded just showed up.**

You're right. Claude Code 2.1.259 narrowed `allowedMcpServers` so that it governs only the MCP servers that users add. A literal server in `managed-mcp.json` that your allowlist used to filter out therefore loads when you upgrade, which explains the one that appeared.

To keep that server off, use `deniedMcpServers`. Omitting it from the allowlist no longer has that effect, so it is worth comparing `managed-mcp.json` with your allowlist to find other servers that were being filtered out the same way.